**Inputs of `left_click`, `type`, and `key` (Python computer toolset)**

`left_click`, in a driver for the beta computer toolset of the Claude Python SDK, receives `input.coordinate` as `[x, y]`, or `None` to click at the cursor. Its `input.text` is a modifier to hold, such as `"shift"`. The method returns nothing, and Claude reads "Clicked." `type` receives `input.text`, and `key` receives `input.text` plus an optional `input.repeat`. Below, `self.display` is your own desktop wrapper.

```python
def left_click(
    self, context: BetaToolsetCallContext, input: BetaComputerLeftClickInput
) -> None:
    self.display.click(input.coordinate, input.text)

def type(
    self, context: BetaToolsetCallContext, input: BetaComputerTypeInput
) -> None:
    self.display.type(input.text)
```